**Q: Our support bot has sessions that last all afternoon. Someone wrote a leaner system prompt, and ops wants to hot-swap it into the live sessions at lunchtime. Any objection?**

Yes. Apply it to new conversations and let the open ones finish on the old version. On the Claude API, changes that shrink a prompt, such as cutting instructions, rewriting tool descriptions or deferring tools, are edits to the `system` or `tools` parameters. They belong between conversations, not partway through one. Changing the tools, or editing anything already sent, can restart the prompt cache, which is the stored prefix that lets Claude skip reprocessing the start of a request. If a running conversation needs a new instruction, an append-only form such as a mid-conversation system message is the alternative to rewriting `system`.